# Architecture Decision Record: Tool Runner or Hand-Written Loop

**Context.** Our inventory assistant runs on Claude Opus 5.5 (`claude-opus-5-5`) and uses thinking, Claude's reasoning before an answer, together with tools. We have not settled on a hosting platform. Thinking with tool use is stable on all of these, so the feature does not narrow the list:

- Claude API
- Claude Platform on AWS
- Amazon Bedrock, and Amazon Bedrock (bedrock-runtime)
- Claude Models on Google Cloud, both Anthropic managed and Google managed
- Microsoft Foundry

The feature is also eligible for zero data retention (ZDR), subject to restrictions for Covered Models.

**The obligation.** After a tool call, Claude is still in the middle of one response and needs the reasoning that produced the call. Whatever returns the tool result has to return the whole assistant message too, with each `thinking` and `redacted_thinking` block in its original position.

**Option A: the tool runner.** It returns those blocks alongside tool results with no extra code from us.

**Option B: our own loop.** The resending becomes our job. A message sent back unmodified lets Claude continue its reasoning. A bug that discards all thinking blocks makes Claude lose it, and this can happen with no error to alert us.

**Ruled out as a factor.** Multi-step lookups don't hinge on interleaved thinking, which affects only where thinking blocks show up. Claude chains tool calls with it or without it. Interleaving applies to client tools and server tools alike, and with server tools one response may contain thinking blocks between its calls.

**Decision.** Use the tool runner. Any later hand-written loop must store and replay assistant messages whole.